The approval-levels question in the cold-start interview of Anthropic's commercial-legal plugin asks who signs off when a contract review finds something that needs a more senior person. Three cases are named: a term above playbook (the team's stated negotiating positions and fallbacks), a risk that needs a second opinion, and a decision above the user's authority. A higher limitation-of-liability cap and an indemnity structure outside the fallbacks are the examples of above-playbook terms. The user can give a name, give a role such as the GC, the boss or the deal partner, or say "I decide myself."